**I need Claude usage and cost from 2025, and the new analytics endpoints won't go back that far. Is the history gone?**

Use the older Admin API reports. `GET /v1/organizations/usage_report/messages` and `GET /v1/organizations/cost_report` are legacy but still supported, and they have no earliest date. They are the right choice for anything before 2026-01-01 or more than 456 days ago, the limits of the beta Usage and Cost Analytics API. They aren't in the SDKs, so call them over raw HTTP.

Availability depends on your platform. Claude Console organizations have both reports. Claude Models on Google Cloud (Anthropic managed) offers the usage report and no cost report. Claude Platform on AWS has neither one.